A language-tutoring app lets students go back and fix typos in messages they sent earlier. The backend rewrites that message in the stored history, then resends the whole conversation, including the model's earlier reasoning. The design dates from Claude Haiku 4.5, and the team is now moving to Claude Haiku 5.5.

Claude Haiku 5.5 has preserved thinking, which affects this pattern. Thinking blocks are the parts of a response that hold the model's reasoning, and replaying them means sending them back in later requests. On Claude Haiku 5.5, editing earlier turns invalidates those replayed thinking blocks. It is one of the breaking changes for code written for Claude Haiku 4.5.

An app that wants its replayed thinking blocks to stay valid should leave earlier turns unedited. The tutoring app can add the student's correction as a new message at the end of the conversation.